**Enabled the router, but my testers see no "auto" in the model picker. What do I check?**

Three things are worth checking for Auto, the model router in unified Claude (beta for Enterprise plan organizations):

1. Confirm that Efficient mode is off. A role with Efficient mode on doesn't get Auto, so turn it off and save first.
2. Open Organization settings > Members and verify that the users are testing with a "Custom" role.
3. Ask them to reload Claude, which users should do after the router has been enabled.

Also make sure they are in the unified Claude experience, since Auto isn't offered in the separate chat and Cowork products or in Claude Code.